To record which data each part of a pitch deck template needs and where to find it, a three-column table is used:

| Template Section | Required Data | Source Location |
|---|---|---|
| [Section name] | [Data needed] | [Where to find it] |

It follows an inventory of market sizes and ranges, growth rates such as compound annual growth rate (CAGR) and year-over-year (YoY), company names and descriptions, segment definitions, financial metrics, citations with dates, and footnote content. Both steps belong to the Content Mapping Reference of the pitch-deck skill in Anthropic's Pitch Agent plugin (anthropics/financial-services).